**Briefing: What the Claude Opus 5.5 Release Changed for Plans and Claude Code**

Anthropic opened the Claude 5.5 family with Claude Opus 5.5, the first model to carry that family's version number. The release came with three changes that concern subscribers and people who use Claude Code.

**Usage limits.** Anthropic raised the five-hour usage limits on four kinds of plan: Pro, Max, Team and seat-based Enterprise. For Enterprise customers the condition matters, because the increase was announced for seat-based plans specifically.

**Default model.** In Claude Code, the Pro and Team Standard plans switched to Opus as their default with this release. The group is narrower than the one that received higher limits. Only Pro and Team Standard were named, and the change concerns Claude Code.

**Fast mode.** Claude Opus 5.5 has a fast mode, which Anthropic labels a research preview. It runs up to 2.5x faster and is offered in two places, Claude Code and the Claude Platform. Its price is $8 per million tokens of input and $40 per million tokens of output. The 2.5x figure is an upper bound, as "up to" indicates.

A Pro subscriber who works in Claude Code is therefore covered by both plan changes, the higher five-hour limits and the Opus default. A Max subscriber is named for the higher limits.